"What should page me?" asks the on-call engineer at a company that writes product descriptions for online shops. The company runs Claude through Amazon Bedrock, holds the bucket of retained conversations for one shop, and has no alerting on that bucket yet.

The setup is Enterprise Frontier Safeguards (EFS), where retained prompts and responses sit in storage the customer controls. Whoever holds the S3 bucket and KMS key also reviews Safety Cases for that end customer, so here the reviewing falls to the description company. To keep a Safety Case from going unnoticed, the bucket needs S3 event notifications on two locations:

```text
review-cases/
review-notices/
```

Both should be configured when the bucket is created. If the shop held the bucket and key instead, the shop would set up the same two notifications and review the Safety Cases itself.